**Does standard tier on the Claude API come with reserved capacity, or a better place in line than other customers?**

Neither. Standard is the default service tier for all Claude API requests, and it runs with best-effort availability. The API prioritizes a standard request alongside all other requests, so it gets no head start over them. Being served ahead of other traffic is what Priority Tier does, and that tier is limited to organizations with an existing capacity commitment, since commitments are no longer sold. Service tiers are a legacy feature; if best effort is not enough and you need guaranteed capacity, contact Anthropic sales.